A museum's audio-guide app offers Claude, through the Claude API, a function named "lookup" whose schema is a single free-text field. Claude never calls it. A second function, which sets the narration language, sometimes receives the wrong kind of value or a language that isn't on the list. The developer wishes there were a way to show Claude what a good call looks like.

Tool definitions on Claude Platform accept `input_examples` for that purpose: they make the intended use concrete. Add them to "lookup", since an overly generic schema is a likely reason a tool goes uncalled. Add them to the language tool as well, because they are a fix for wrong parameter types and, when they show valid choices, for values outside an enum. For a tool that is never called, also check the tool list for duplicate names.